**Q: I came across something called ic-memo in Anthropic's financial-services repo. What does it actually do, and can a fund just act on what it produces?**

The ic-memo skill belongs to the valuation-reviewer agent plugin in Anthropic's GitHub repository anthropics/financial-services. It drafts a structured investment committee (IC) memo for private equity deal approval, pulling due diligence findings, financial analysis and deal terms together into a professional, IC-ready document.

A fund should not act on the draft as it stands. The repository's README says its agents draft analyst work product for review by a qualified professional, that every output is staged for human sign-off, and that nothing in the repository constitutes investment, legal, tax or accounting advice. The README also makes users responsible for verifying outputs.